An event-ticketing company holds several accounts for calling Claude, and a home-made router sends each incoming support message to whichever one is least busy. A single customer chat can therefore hop between accounts from turn to turn. The chats run on Claude Opus 5 and will soon use Claude Opus 5.6.

That router needs a change. If you use several accounts, keep each conversation in its original account, or in a linked one, when migrating Messages API code to Claude Opus 5.6. The step covers migrations from Claude Opus 5.5, 5, 4.8, 4.7, 4.6, 4.5, 4.1, and Claude Sonnet 5.

In practice, the ticketing team can record which account started a chat and route later turns there or to an account linked with it. The choice of least busy account then happens once, when the conversation begins.